Connectors on a user's claude.ai account can be used by Claude Tag inside a Slack channel, under two conditions. They apply only to that user's own requests, and Claude uses them only after the user allows it. This is an addition to the usual channel arrangement, in which Claude acts with service accounts that an admin provisions and queries connected services with the channel's credentials.